**Getting a typed profile object back from Claude instead of free text**

A knowledge graph pipeline wants each entity profile as a Python object with known fields rather than as loose prose. In the Claude Cookbook's knowledge graph construction guide, `claude-sonnet-5-5` writes the profile with a 4096-token limit, and the Pydantic class describing the profile is handed to the request as its output format. The summarizing function then returns the parsed object directly. This is structured outputs in the Anthropic Python SDK, done through `client.messages.parse` with `output_format=EntityProfile` and read from `response.parsed_output`.

```python
class TimeRange(BaseModel):
    start: str
    end: str

class EntityProfile(BaseModel):
    summary: str
    key_facts: list[str]
    time_range: TimeRange

response = client.messages.parse(
    model="claude-sonnet-5-5",
    max_tokens=4096,
    messages=[{"role": "user", "content": SUMMARIZE_PROMPT.format(
        name=name, etype=G.nodes[name]["type"], excerpts=excerpts, relations=relations
    )}],
    output_format=EntityProfile,
)
profile = response.parsed_output
```